**The QuickBooks fallback in report-builder**

The report-builder skill in Anthropic's small-business plugin has a fallback for three QuickBooks failures: an empty response, a sync-in-progress state, and an auth error. In any of these cases Claude marks the affected metrics "n/a — QuickBooks unavailable" and carries on with the other connected tools. The skill also sets two prohibitions. Claude does not retry the call in a loop, and it does not ask the owner to reconnect QuickBooks partway through the report.